**I remember `Voice connection failed` in Claude Code turning out to be a muted mic. Should I start with my audio settings again?**

That memory likely comes from an older version. Before v2.1.200, a silent microphone could be reported as a connection failure, making an input device problem look like a network one. From v2.1.200 on, a recording that captures no audio gets its own message, `No audio detected from microphone`.

`Voice connection failed` means the connection failed, so your voice dictation recording never made it to the transcription service. Check your network and then try dictating again.